**Q: I'm new to the Claude Platform and keep seeing people mention "low effort" or "high effort." Is that something I can set myself?**

Yes. Effort is a setting on the Claude Platform, and Anthropic describes it briefly: "Choose how hard Claude works on a task." The developer makes the choice. Customer testimonials on Anthropic's Claude Platform page show it in use. One customer reported that Claude Opus 5.5 at its lowest effort setting beat Opus 5 at high effort on that customer's benchmark, and another said Claude Opus 5.5 is the first model it would default to at medium effort.